An ordinary flagged message, one sent without any user profile, can return a 404 on Claude Platform even though the key in use is capable of reading user-profile messages. Check whether the request is still carrying a profile ID, perhaps left over as a default from an earlier read. For messages with no user profile, Anthropic's Safety Cases API (beta) treats any such ID as a failed lookup. Removing the `anthropic-user-profile-id` header from that request is the fix.